A finance administrator at a marketing agency wants a monthly per-person summary of Cowork activity. His report groups records by email address, and the overnight scheduled jobs that run in the cloud land in a bucket with no name.

Cowork's OpenTelemetry monitoring (Team and Enterprise plans) has a better key for this. To group events from cloud sessions by user, he uses `user.account_uuid`, the user's account UUID. The two alternatives are unreliable there. `user.email` can be absent in a cloud session, for example when a scheduled task runs in the cloud, which explains his unnamed bucket. `user.id` is a random value in cloud sessions and can change when a session stops running and resumes.

`user.account_uuid` is one of the account attributes, so it appears on first-party deployments only.